The usage endpoint `/v1/organizations/usage_report/messages`, in Claude Platform's legacy Usage and Cost API for Claude Console organizations, lags behind live traffic. Usage typically appears within about 30 minutes after an API request completes, and delays can be longer. The lag affects recent time buckets, which are the fixed intervals (`1m`, `1h` or `1d`) used to aggregate usage. One that ended in the last 30 minutes or so can come back incomplete or empty until its usage arrives.